An engineering manager at an online tutoring business hears that the team's Claude prompt scored badly in testing. A single number tells him little. He wants to read what the prompt really produced and why each answer earned its mark.

Running an evaluation with the Python `PromptEvaluator` class from Claude Academy's "Claude with Amazon Bedrock" course generates a report file named output.html. The evaluation is started with the class's `run_evaluation` method, which compares a prompt's output against expected criteria. He opens output.html in a browser.

The report gives detailed results for each test case: the score, the reasoning, and the actual output that the prompt generated. He can go through the low-scoring cases, read the reasoning next to the output, and decide with his team which prompt engineering technique to apply before the next evaluation.